# Worked example: what a Fable limit reset changes

A Fable limit reset, granted to eligible paid Claude plans for the November 9, 2026 launch of Claude Fable 5.2, acts on two limits in different ways. On the weekly limit, it returns only the usage spent on Fable models (Fable 5.2, Fable 5.1, and Fable 5). On the five-hour limit, where the account has one, it refills the entire window, whichever models used it.

**Case A: an account with a five-hour limit.** Priya has used 80% of her weekly limit. She goes to Limit resets and selects "Reset for free", and the change applies right away.

| | Before | After |
|---|---|---|
| Weekly usage on Fable models | 50% | 0% |
| Weekly usage on other Claude models | 30% | 30% |
| Weekly total | 80% | 30% |
| Five-hour window | Partly spent | Fully refilled |

**Case B: a verified Ultra account.** Tomas has the same 50% and 30% split. His weekly total also falls to 30%, and that is the only effect, because verified Ultra accounts have no five-hour limit to refill.

In neither case do the limits grow. Fable models remain capped at 50% of weekly usage limits, so Priya and Tomas can spend the Fable share again but can't go past the cap.

Neither of them had to reach a limit first, since a reset works at any point before its expiry. The action is final, though: once the button is selected, that reset is used and can't be taken back.